**Q: I just started using Claude Code and Claude made some edits I don't like. Is there an undo button, or did I need to turn something on first?**

No setup was needed. Claude Code has a feature called checkpointing that follows Claude's file edits automatically while you work. Each checkpoint is a restore point for the files Claude has edited, so you can return them to an earlier state.

To undo edits, type either of these in your session:

```
/rewind
/undo
```

`/undo` is an alias of `/rewind`, so both do the same thing: they open the rewind menu, where you pick the point in the session you want to go back to.